# Questions and answers: thinking tokens in a one-letter reply

These questions concern a Claude Messages API request to `claude-opus-5-6` that has a single `user` message with a multiple-choice question. Its `system` prompt tells Claude to work the answer out in its thinking and reply with only the letter in plain text. An example response includes these fields:

```json
{
  "content": [
    {"type": "thinking", "thinking": "", "signature": "EosnCkYICxIMMb3LzNrMu..."},
    {"type": "text", "text": "C"}
  ],
  "model": "claude-opus-5-6",
  "stop_reason": "end_turn",
  "usage": {"input_tokens": 95, "output_tokens": 31}
}
```

**Why is there a `thinking` block when the request has no thinking setting?** `claude-opus-5-6` has thinking on by default. Some Claude 4.6 and later models have it off by default, and sending `thinking: {"type": "adaptive"}` turns it on for them.

**Why is the `thinking` field an empty string?** The request didn't ask for a summary of the thinking, so the field comes back empty.

**Does an empty field mean the thinking was free?** No. Thinking is billed as output either way, which explains 31 output tokens for the answer `C`.

**How can the count be reduced?** Set a lower effort level, which uses fewer tokens.

**Could `max_tokens` be `1`, given that the answer is one letter?** Thinking tokens count toward that limit, so the request sets a value such as `1024`. A response that stops with `stop_reason: "max_tokens"` might contain no `text` block at all. The parameter is spelled `maxTokens` in the Java and PHP SDKs and `MaxTokens` in the C# and Go SDKs.